**Why a saved file cannot replace the reply**

People read the reply, so a document that exists only as a file has escaped both reading and checking. For that reason each document appears whole in the reply, and a Word or Excel file may accompany it but not stand in for it; `.txt` is excluded. Two related rules apply: records passed to other skills get saved and summarised with no raw YAML pasted in, and an approver's name comes from asking, not from the account. These requirements belong to `ncr-writeup`, the nonconformance report skill in Claude for Manufacturing.